**Decision guide: which interface for counting Claude tokens?**

Accurate token counts for Claude models come from one place in the Claude API, the `count_tokens` endpoint at `POST /v1/messages/count_tokens`. Your choice concerns how to call it.

**You want a quick number for a file at the shell.** Use the `ant` command-line tool:

```sh
ant messages count-tokens --model claude-opus-5-6 \
  --message '{role: user, content: "@./CLAUDE.md"}' \
  --transform input_tokens -r
```

The message content `@./CLAUDE.md` points at the file to be counted, and `--transform input_tokens` picks the count out of the response.

**You are writing TypeScript.** The Anthropic TypeScript SDK names the method `countTokens`, in camel case. Call `await client.messages.countTokens({model, messages})` and take the number from `.input_tokens` on the returned object. The field keeps its underscore even though the method name has none.

**You are writing Python.** The Anthropic Python SDK method is `client.messages.count_tokens`, which takes `model` and `messages` arguments.

**You are considering a local tokenizer library instead.** Rule it out if the library is `tiktoken`, `gpt-tokenizer`, or something similar, because the figures that such libraries produce are incorrect for Claude.

All three supported routes take a model ID. Counts are specific to each model, so supply the ID that your inference requests will use.